**Switching a high-volume classifier with tools from Claude Haiku 4.5 to Haiku 5.5. Does the fixed per-request tool overhead change?**

Yes, it goes down. The fixed part is the system prompt that the Claude API adds automatically to enable tool use when the request provides at least one tool. With `tool_choice` at `auto` or `none`, Claude Haiku 4.5 needs 496 tokens and Claude Haiku 5.5 needs 286, which is 210 fewer. With `any` or `tool`, the count falls from 588 on Claude Haiku 4.5 to 406 on Claude Haiku 5.5, which is 182 fewer.

These counts cover only that system prompt. Your tool definitions and any `tool_use` or `tool_result` blocks add tokens separately on both models.